The ZoomInfo plugin is used by describing a desired go-to-market outcome, after which Claude selects the best-fitting skill and tools. Its listing in the Claude plugin marketplace offers sample prompts, among them "Build a list of VPs of Engineering at Series B startups in NYC with 50-200 employees," "Find companies like Snowflake and rank the best-fit accounts," and "Size the TAM for mid-market fintech in North America." TAM stands for total addressable market.